**DMs that continue after Claude Tag is limited to channels**

An admin can restrict Claude Tag to a few Slack channels and find that members with a connected Claude account can still message Claude one-to-one. Workspace and channel switches don't reach those conversations. Shutting them off means turning off the **Allow direct messages** toggle. For one-to-one DMs sent by members with no connected Claude account, which can bill to the organization, the admin uses a control of their own.